`client.beta` is the namespace of the Anthropic Ruby SDK whose methods accept `betas:`, the array of Claude API beta names for a request. `client.beta.messages.create` takes it, whereas the non-beta `client.messages.create` does not: `betas:` is not valid on that path. The task budgets beta for Claude Opus 5.6 illustrates the correct pairing.

```ruby
client.beta.messages.create(
  model: :"claude-opus-5-6",
  max_tokens: 16000,
  output_config: { task_budget: { type: :tokens, total: 64_000 } },
  tools: [...],
  messages: [...],
  betas: ["task-budgets-2026-03-13"]
)
```